**Where do settings for a single browser action live? I only want to change one and leave the rest alone.**

Put them under `configs` in the `browser_toolset_20260801` entry of your Claude API request. Each key is a member name (a member is one action in the toolset), and each value accepts two fields: `enabled`, which decides whether Claude is offered the member, and `defer_loading`, which concerns deferral for tool search and must match across all enabled members. Members you don't list keep their defaults.

```json
{
  "type": "browser_toolset_20260801",
  "configs": { "hold_key": { "enabled": false } }
}
```

The entry also accepts `cache_control` and `allowed_callers`. For the rules these fields have in common with the computer use toolset, follow the client toolset rules.